**Q: What's the outline of Teaching AI Fluency on Claude Academy?**

The course has three sections, with seven lessons in total.

- "Introduction and approaches to teaching AI Fluency" has 3 lessons. It covers scaffolding student AI Fluency through the 4D Framework (Delegation, Description, Discernment and Diligence).
- "Assessing AI Fluency" has 2 lessons. It covers designing assessments and assignments that develop and measure student AI Fluency alongside disciplinary expertise.
- "AI's Impact on disciplinary content" has 2 lessons. It covers building institutional capacity for responsible and meaningful AI integration in pedagogy, assessment and curricula across disciplines.